A lawyer preparing for a general counsel or outside counsel call about a single case can get a deep briefing on it from Matter Briefing, run as `/litigation-legal:matter-briefing`. To see how risk is distributed, which deadlines are approaching and which matters have gone stale, the command is `/litigation-legal:portfolio-status` (Portfolio Status). Weekly drafts requesting status updates across the active portfolio come from `/litigation-legal:oc-status` (Outside Counsel Status). All three belong to the `litigation-legal` plugin in Anthropic's anthropics/claude-for-legal repository, whose outputs are drafts for a lawyer to review rather than legal advice.